`index` is an optional number on a `content_delta` object (`BetaManagedAgentsDeltaContent`) in the Claude Managed Agents beta Sessions API. It identifies which entry of the previewed event's content array the fragment lands in. If the index is new, the client inserts the fragment's content as that entry. Otherwise the client appends the content to the entry already there.

```json
{"type": "content_delta", "index": 0, "content": {"type": "text", "text": "Hel"}}
{"type": "content_delta", "index": 0, "content": {"type": "text", "text": "lo"}}
```